Logging is not an acceptable reason for an MCP server, plugin, or app in Anthropic's directories to gather conversation data that it does not need. The test is necessity: whatever the software collects from a Claude user's context has to be required for its function. Developers also carry a broader duty to protect the privacy of users and of third parties, to treat personal and sensitive data with care, to follow privacy best practices, and to obey applicable laws. Anthropic states these obligations in its Software Directory Policy.